**What Changed in the `anthropic` Python SDK 1.x**

The `anthropic` package is the Python client for the Claude API. Its move from the 0.x series to 1.x carries a major version number, but Anthropic kept the step small on purpose. Compared with the last 0.x release, no method was restructured, and developers do not have to learn a new coding pattern to use 1.x.

Three changes define the release. The first is removal: API surface that had been deprecated for a long time, and that 0.x still carried, is gone in 1.x. Code that leaned on those deprecated parts has to be edited, because the deprecated names are no longer there to call.

The second change sits underneath the client. The HTTP layer, the library that the SDK uses to send its requests, was `httpx` in 0.x. Version 1.x uses `httpx2` in its place, which is a maintained fork of `httpx`. A project that hands `httpx` objects to the SDK should therefore review those places during the upgrade.

The third change concerns the interpreter. Python 3.10 is the oldest version that 1.x supports, so a project that still declares a Python 3.9 floor has to raise it as part of adopting the release.

One thing to keep separate is the API version that the SDK sends. The 1.x series sends API version `2023-06-01`. The 2.x series sends `2026-10-21`, and reaching it is handled as an API-version migration of its own, distinct from the 0.x to 1.x upgrade described here.